**Q: Is Claude Code something only computer science students would use at a university?**

Anthropic doesn't limit it that way. It says that in courses across disciplines, students get a collaborator to build understanding. Anthropic also presents Claude Code to higher education as a research tool: you write and debug research code directly in your terminal or IDE (integrated development environment). By Anthropic's description, Claude works through analysis scripts, data pipelines, and computational problems, and it explains its reasoning while doing so.